**Briefing: model and effort selection in Claude Duet**

Anthropic's Claude changelog entry of December 21, 2026 is titled "You can now choose a model and effort level in Claude Duet." It announced two choices for Claude Duet users: which model to use, and which effort level to use with it.

*Who gets it.* Users on Pro, Max, and Ultra plans can make both choices. On Team plans, the choices are available when the organization's settings allow it. The changelog tags the entry with two account types, Individual and Team.

*Where it lives.* Both the model and the effort level are picked in Settings.

*What it covers.* A selection made there applies in two places. One is chat, and the other is tasks that the user starts. In the entry's own words, "your choice applies to chat and tasks you start."

*What the entry pictured.* The announcement came with an image of the Claude Duet settings on a green background. Two controls were shown, one labeled Model and one labeled Effort. Model was set to Opus 5.6, and Effort was set to Default.